An AWS administrator handling permissions for Claude Managed Agents had new items to review after May 29, 2026. On that date, multiagent orchestration, self-hosted sandboxes, and webhooks became usable on Claude Platform on AWS, which is the Claude API accessed through AWS with IAM authentication. New IAM actions accompanied the three features, and so did a managed policy, whose name is `AnthropicSelfHostedEnvironmentAccess`.